**Q: I changed my computer use agent's model to Claude Opus 5.5 on the Claude API and immediately got a 400. A colleague on Bedrock has no trouble with the same tool. Why?**

If your request uses the earlier `computer_20251124` tool, that is the expected result. On the Claude API and on Google Cloud, Claude Opus 5.5 accepts only the computer toolset, `computer_toolset_20260801`, and returns a 400 for `computer_20251124`. Amazon Bedrock still accepts the earlier tool for Claude Opus 5.5, which accounts for your colleague's experience.

Migrating involves changes to both the request and the agent loop that handles Claude's calls. Test them on Claude Opus 5, which accepts both forms. Once the toolset version works there, move to Claude Opus 5.5.